**How should I write a token to disk on the Agent Proxy's Linux VM?**

*What's the recommended way to save a bearer token for the self-hosted Agent Proxy without it reading a half-written file?*

Save this script on the proxy's VM as `/usr/local/sbin/save-agent-proxy-secret`, owned by root at mode 755:

```bash
#!/bin/bash
set -eu
umask 077
DIR=/etc/agent-proxy/secrets
[ -t 0 ] || { echo 'Run this in a terminal' >&2; exit 1; }
install -d -m 755 "$DIR"
read -rs -p 'Token: ' TOKEN
echo
[ -n "$TOKEN" ] || { echo 'No token entered' >&2; exit 1; }
TMP=$(mktemp -p "$DIR")
trap 'rm -f "$TMP"' EXIT
printf 'Bearer %s' "$TOKEN" > "$TMP"
chown agent-proxy:agent-proxy "$TMP"
mv "$TMP" "$DIR/example-api-token"
echo Saved
```

It requires a terminal, reads the token silently, and writes a temp file under `umask 077`. After setting the owner to `agent-proxy:agent-proxy`, it uses `mv` to replace the file in one step, so the proxy reads only a whole value. Kubernetes deployments skip this script.